A product catalog vanished from a retailer's shopping assistant, and nobody on the team remembers removing it. The developer considers wrapping every file call in custom logging, though that would miss anything done by hand in the Claude Console.

When an organization's Compliance API is on, its Activity Feed records Files API operations made from the Claude Console, a CLI sign-in, or a Developer API key. Three operations are covered, each with its own activity type:

- An upload, `POST /v1/files`, is recorded as `platform_file_uploaded`.
- A content download, `GET /v1/files/{file_id}/content`, is recorded as `platform_file_content_downloaded`.
- A deletion, `DELETE /v1/files/{file_id}`, is recorded as `platform_file_deleted`.

If the Compliance API was on when the catalog was deleted through one of those routes, she looks for a `platform_file_deleted` entry in the feed.